"Source of truth decides direction" is a rule in `join-keys.md`, the join reference of Claude for Manufacturing's `data-consolidate` skill. A source of truth is the system designated as the reference for a given join key. When two sides of a join disagree on a key's shape, the rule tells Claude to normalize toward that system rather than toward whichever side has more rows. The ERP item master therefore remains the reference for part numbers even when the MES export has ten times the volume.